**Decision guide: which admin permission opens which page in Claude Enterprise**

On Claude Enterprise plans, a custom role can carry admin permissions, which give members access to administrative areas without making them Owners. They apply only to members whose role is set to "Custom." To pick a permission, start from the Organization settings page the person needs.

| The person needs | Grant this |
|---|---|
| Plugins & skills | Libraries (View or Manage) |
| Connectors | Libraries (View or Manage) |
| Directory | Directory management (Manage) |
| Projects | Owner access (Manage) |
| Claude Meetings (beta) | Owner access (Manage) |

**Someone who only inspects plugins and skills.** Libraries at View is enough. The Plugins & skills page then opens read-only: the Add menu is missing, availability settings are missing, and the member can't approve or deny publish requests. Choose Manage for anyone who must act on those requests.

**Someone who rolls out the new version of projects.** The Projects page is where the new version is turned on or off and where you choose which roles can use it. A custom role needs Owner access for that. Owner access is a beta permission that gives a custom role all the admin permissions of an Owner. Admins, and custom roles that can manage members, get a read-only Projects page.

**Someone who administers Claude Meetings.** Assigning the built-in Admin role doesn't help, because that role can't open the Claude Meetings page. A custom role reaches it through Owner access.

After you save the role, expect the member's organization settings to be shorter than an Owner's. Sections outside the member's permissions don't appear at all, so a role holding only Directory management shows just what that permission covers.